Claude-issued auth is a beta identity source within Enterprise-managed auth for Claude connectors, on Team and Enterprise plans. With it, Claude indicates to a connector which user has signed in to Claude, and it does so under an issuer URL that is unique to the organization. Neither an identity provider nor single sign-on (SSO) is needed. At the connector, users are matched by their email address.